A QA tester wants to try HD video on a staging page with an embedded Zoom meeting this afternoon. The operations team cannot change the server until next week.

HD (720p) sending needs SharedArrayBuffer, a web API for shared memory in JavaScript. For quick testing without server changes, the Zoom plugin in Anthropic's knowledge-work-plugins repository lists Chrome Origin Trials as an option for the Meeting SDK Web. The tester registers at Chrome Origin Trials (developer.chrome.com/origintrials/#/trials/active) and adds a meta tag containing the token to the page:

```html
<meta http-equiv="origin-trial" content="YOUR_TOKEN_HERE" />
```

The plugin's reference warns that this method is for testing only, must be renewed every 3 months, and will be deprecated. It is the only temporary method among the five listed, so the production site still needs one of the permanent ones, such as cross-origin isolation headers.